**After sorting out the failure, can I jump straight back to `--scale tunnel-client=2`, or does the whole connect token switch start over? Docker Compose install of a Claude Enterprise MCP tunnel.**

It starts over. Once the cause of the failed second tunnel client is corrected, begin at the first step, **Store the new token**, which writes the new connect token to `data/connect-token`. If you restored the old token during recovery, that file holds the old value until you do this. Make sure that your secrets manager still has the old token, because the step replaces the stored one.

Then continue in order, all in one shell: start a second tunnel client, and stop the old one only when the new client's logs show `relay authenticated`.